Someone on a paid plan who wants a remote MCP server set up as a claude.ai connector can do it without leaving the terminal. The release of December 3, 2026, Claude Code 2.1.335, introduced the `--web` flag on `claude mcp add` for that purpose.

Switching every MCP server on or off together also changed in that release. The terminal began requiring the word `all`, as in `/mcp disable all`. A bare `/mcp enable` or `/mcp disable`, with no server named, brought up the MCP screen from then on.